**Q: I'm worried that switching to the merged Chat and Cowork setup will break our scheduled tasks and wipe out past sessions. Will people need to rebuild everything?**

No. When a Claude Enterprise organization turns on the unified Claude experience (the Chat and Cowork unified setting), most scheduled tasks keep running with no changes. The ones to watch are tasks that use files or tools on a member's computer. Those need that computer to be on and the Claude desktop app to be open, so a task that reads a local folder depends on the machine being up. Session history carries over as well. Sessions that were run locally stay on the computer where they ran.